**I've seen the listing and bookkeeping tools in Orla's connector for Claude. Is there anything for risk checks or net worth too?**

There is. Among its 18 tools, the Orla connector for Claude includes five risk tools, whose names all begin with `orla_risk_`:

```
orla_risk_alerts
orla_risk_case
orla_risk_check
orla_risk_counterparties
orla_risk_trace
```

Three other tools sit outside the listing, writing and risk groups: `orla_net_worth`, `orla_split_balances` and `orla_whoami`. On the risk side, Orla limits the reading of open fraud findings to business spaces with counterparty monitoring, and fraud verdicts are not offered through the connector.